An energy-analytics firm reaches Claude through both AWS and Google Cloud. The engineer writing its runbook can't find where, in either setup, the agreement for offering clients a no-retention option gets signed.

The agreement is the **Platform Zero Data Retention terms**. An admin of the organization that creates user profiles accepts them under **Programs** in the Verification Portal. The way in differs:

- **Claude Platform on AWS:** sign in to the Claude Console from AWS with the **Admin** role.
- **Claude Models on Google Cloud (Anthropic managed):** open the Claude Console from Google Cloud.

From either console, the admin goes to the Grants or Programs page (platform.claude.com/settings/grants) and clicks **Open Verification Portal**. A firm offering zero data retention (ZDR) from several organizations separates traffic in all of them before accepting, because early acceptance can give ZDR to ineligible clients.